Several prospects have asked Tomás, a freelance video editor, for estimates this quarter. He has lost track of who is close to signing, who went quiet and how much money is in play.

In the Bonsai plugin for Claude, the deals feature covers this. It lets him track leads, set deal values and move deals through his pipeline stages, the steps a potential job passes through on the way to becoming paid work. Bonsai says the feature means a user always knows what work is coming and which leads need a follow-up. With Bonsai connected, Tomás records a prospect by asking Claude in plain words, following Bonsai's example: "Add a $12,000 deal for Acme." The plugin's tool list includes `create_deal`.